**Does the per-session Git byte count on self-hosted Claude Managed Agents add up over the session's whole life?**

It doesn't. The count returns to zero each time a sandbox picks up the session. Between those points, one server adds up the session's Git uploads and downloads and compares the total with `git.max_session_transfer_bytes`, which defaults to `8589934592` bytes (8 GiB). Once the total hits the limit, the server answers the session's next Git requests with a `403`. If sessions regularly run into that refusal, raise the value or set it to `0`, which removes the limit.